**We started replacing the CA on our Claude Enterprise MCP tunnel, then went back to the old one. Now a token has leaked and I'm listing expected CAs. Can I leave the abandoned new CA off?**

That depends on what your proxies might be serving. If you returned to the old certificate authority (CA) and a proxy might still serve a certificate from the new one, add the new CA's fingerprint to your list. Consider proxies on added hosts as well.

The list is what the Owner compares with **Certificates** on the tunnel's page during the leak check. It should cover any CA that a proxy might still serve, because revoking a CA makes requests fail immediately on any install that still uses it.